**What is Allium in the Claude marketplace? I keep seeing it listed and don't know what it's for.**

Allium is a connector listed in the Claude marketplace for querying and analyzing blockchain data inside Claude. Its listing summarizes it as "Query and analyze blockchain data with Allium." You ask a question in plain language, and the listing says you can go from that question to an analysis in one conversation. Along the way, the connector can look up tables in Allium's schemas and docs, run SQL, pull prepared metrics, and save the results as queries, charts, or dashboards.